The manager of an online gaming community wants an AI model to judge chat logs against the house rules. She is unsure how the instructions should open so that the model approaches the job as a specialist.

The practice that covers this is role setting, one of the prompt engineering best practices used in templates from the prompt generator that Anthropic announced for its Console on May 20, 2024. In role setting, Claude is encouraged to take on the characteristics of an expert at the chosen task. Anthropic's content moderation example shows how it reads:

```
You will be acting as a content moderator to classify chat transcripts as either approved or rejected based on a provided content moderation policy.
```

That sentence names the expert role, the job of classifying transcripts, the two possible outcomes and the policy that governs them, which matches what the manager needs.